**I read that Adalat AI's WhatsApp helpline for Indian court cases already works in ten or more languages. Is that right?**

No, that figure was a goal. When Anthropic published its case study of Adalat AI, the nonprofit's Claude-powered case information helpline on WhatsApp translated court documents into four languages: English, Hindi, Kannada, and Malayalam. Reaching 10 or more Indian languages was listed as a plan for the future. Adalat AI named a second plan alongside it, which was to deepen its integrations with state court systems. Language coverage matters for this service because Indian court orders are often long and written in formal English legal jargon, and Claude's job in the helpline is to summarize them and translate them into the language the user chooses.